After a long debugging session in Claude Code, the history gets summarized automatically. The developer then types "now fix that other warning we saw in bar.ts." She worries that the warning did not survive the summary.

It might not have. Autocompact is the automatic summarizing that happens near the end of the context window. Anthropic's April 15, 2026 session management guide says it has often found that bad compacts can happen when the model can't predict the direction of the work. A session focused on debugging might yield a summary that drops the side warning.

The difficulty is compounded by context rot, the decline in performance as context grows: the model is at its least intelligent point when compacting. With one million tokens of context, she has more time to run `/compact` proactively, with a description of what she wants to do.